Following a teammate's notes on linking GitHub to Claude Code cloud sessions, Olu opens a terminal window, types `/web-setup` right at the shell prompt, and gets an error. The notes also listed `gh auth login`, which worked fine in that same window, so the failure puzzles him.

The two commands run in different places. `gh auth login` belongs to the GitHub CLI and runs in the shell. `/web-setup` is a command of the Claude Code CLI and runs inside it. Olu launches Claude Code from the shell first:

```bash
claude
```

Then, at Claude Code's own prompt, he types:

```text
/web-setup
```

On Team and Enterprise plans, the command is available there only after an Owner turns on Quick setup.